An independent bookstore cooperative wants an audit trail of what each sales-analysis script printed. Its developer counts answered tool calls and assumes the script ended after the last one, which sometimes saves the record too early.

Programmatic tool calling, in which Claude's code calls your tools from a code execution container (`code_execution_20260120` or later), signals the end explicitly. Once all tool calls are satisfied and the code has finished, the response includes this block:

```json
{
  "type": "code_execution_tool_result",
  "tool_use_id": "srvtoolu_xyz789",
  "content": {
    "type": "code_execution_result",
    "stdout": "Analysis complete. Top 5 customers identified from 847 total records.",
    "stderr": "",
    "return_code": 0,
    "content": []
  }
}
```

Its `content` has the `type` `code_execution_result`, plus `stdout`, `stderr`, `return_code` and a nested `content` array. The developer can write the record when this block arrives, storing both output streams.